**I don't yet know the right spending limit for a new workload on Claude Managed Agents. Should I set a rough one now or wait until I've seen real numbers?**

Set a rough one now if you may ever want that session capped. In Claude Managed Agents (beta), the optional `budget` object (`Budget` in C# and Go) can be attached only in the request that creates the session. The rule is one-directional: a session that starts with a budget can have it changed or removed later, but a session that starts without one can never be given one. A guess at creation therefore stays adjustable once you have data, whereas skipping `budget` leaves that session uncapped for good.